**Does looking at workspace membership get logged?**

Read access to workspace membership is logged by the Claude Compliance API, not only additions, removals and updates. Listing a workspace's members produces an activity of type `platform_workspace_members_listed` that names the workspace in `workspace_id`. Viewing a single member produces `platform_workspace_member_viewed`, which adds that member's tagged ID in `user_id`. Both kinds can be pulled together:

```
GET /v1/compliance/activities?activity_types[]=platform_workspace_members_listed&activity_types[]=platform_workspace_member_viewed
```